**Q: How do I add a network secret to my Claude Code cloud environment, and can I edit it later?**

A network secret is an API key kept outside the session's VM and attached to requests by Anthropic's agent proxy. For an Anthropic-hosted environment:

1. Open the environment for editing at claude.ai/code.
2. Select the **Network secrets** row in the **Edit cloud environment** dialog.
3. Select **Add secret** and fill in the form.
4. Select **Add**, which saves the secret without the dialog's **Save changes** button.

Repeat for each secret, as they're added one at a time. After saving, you can't view the value again, and changing the hosts means deleting the secret and re-adding it. On Team and Enterprise plans, the Admin and User roles get a shorter form, and Owners handle shared environments from admin settings.